Max and Team subscribers had access on August 12, 2026, while Pro users were due to receive it in a rollout over the coming weeks. That was the availability Anthropic gave on announcement day for the new side panel of the Claude in Chrome browser extension, the version of the panel that runs as a Claude Cowork session.